A developer may want Claude to compute statistics on a dataset, draw a chart, or process an uploaded file without leaving the API conversation. Such jobs call for a place where commands can run and files can be written. On the Claude API, that place is the sandboxed container supplied by the code execution tool. Inside this secure environment, Claude issues Bash commands, runs system commands, writes code, and creates or modifies files as the work requires.